**Attribution lines, titles and labels on initiating-coverage charts**

A small attribution line in 9-point gray italics, positioned by `fig.text(0.12, 0.02, ...)`, tells readers where a chart's data came from. On the two revenue charts of Anthropic's initiating-coverage skill it follows the template "Source: Company data, [Firm] estimates", and on the discounted cash flow (DCF) sensitivity heatmap it is shortened as below. All three also set axis labels in 12-point bold and a "Figure N - ..." title in 14-point bold with `pad=20`. These are mandatory charts 03, 04 and 28 of Task 4 (equity-research plugin, `anthropics/financial-services` repository).

```python
fig.text(0.12, 0.02, 'Source: [Firm] estimates',
         fontsize=9, style='italic', color='gray')
```